**Q: Before I kick off a vendor review with Claude using the Operations plugin, what should I have ready?**

Three inputs. The `/vendor-review` skill in the Operations plugin of Anthropic's anthropics/knowledge-work-plugins repository asks the user for the following:

- **Vendor name**: who is being evaluated.
- **Context**: whether this is a new vendor evaluation, a renewal decision or a comparison.
- **Details**: contract terms, pricing, a proposal document or current performance data.

For example, someone deciding whether to keep an existing supplier would name that supplier, say that the context is a renewal decision, and supply the contract terms, pricing or current performance data. Someone assessing a first-time supplier would call it a new vendor evaluation and could hand over the proposal document.